People who do software work in Claude Desktop have an extra job when their organization allows them to move to a new computer under Claude for Government. Copying the zip export is one part, and the folders they work in must also be copied, each to the same location it had on the old machine. Before importing the zip file, they open every one of those folders in Code, the app's area for software work, and select Trust workspace.